**Q: What is Hebbia, and who is it meant for?**

Hebbia is a financial services AI platform. Its listing on the Claude Marketplace labels it "Powered by Claude" and names three kinds of users: teams in banking, investing, and advisory. Those teams use Hebbia to research, to run diligence, and to build the work they deliver.

The tagline on the listing reads, "Make every deal and investment decision with everything your firm knows." The listing groups what the product offers under five headings: knowledge graph; research, diligence, and analysis; work product; sources and audit; and deployment.